How should a ski resort's snow-report publisher know when to close its terminal program? Its agent runs one slow publishing job in the background, and the developer first tried a fixed timer.

With async tools in Claude Managed Agents (beta, header `managed-agents-2026-04-01`), a custom tool runs while the client keeps reading the session's event stream, and the events signal the end. A basic Python SDK loop has two exits:

```python
case "session.status_idle":
    if event.stop_reason.type != "requires_action":
        print(f"Session idle: {event.stop_reason.type}")
        break
case "session.status_terminated":
    break
```

The first fires when the session goes idle for any reason except `requires_action`, which means a call still waits on the client. The second fires when the session is terminated. A final line of `Session idle: end_turn` shows that the turn finished. The rule is deliberately simple: it assumes a single tool call, no budget, and no other call waiting on the client.